Comparing a human collaborator with an AI system can show tasks the human handled that the learner otherwise had to take on personally. That comparison, which applies only to those who examine both kinds, closes a set of four prompts. The earlier three cover where the 4D Framework's inner loop runs and breaks down, where its outer loop operates, and how the loops interact. Together they form "Now find your own loops" in AI Fluency for Creative Work on Claude Academy.